**Q: Claude on Microsoft Foundry: can it pull in a URL? Which API?**

Yes, through the Messages API. Claude's web fetch tool, which retrieves the full content of webpages and PDF documents, is available on Microsoft Foundry for all models. That holds for both kinds of Foundry deployment: those hosted on Azure and those hosted on Anthropic. The Messages API is the only API listed for web fetch on Foundry, so you enable it by adding a `web_fetch` entry to the request's `tools`. This entry uses the basic version, which both deployment types accept:

```json
{"type": "web_fetch_20250910", "name": "web_fetch"}
```

Check where your deployment is hosted before choosing a newer version, because Azure-hosted deployments support only `web_fetch_20250910`.